A developer is building an internal dashboard with a detail view. When a colleague clicks on one row, the page should show that single session and nothing else. The rows are sessions that people ran in a Claude app on their own computers, signed in with their organization accounts, which Anthropic's Compliance API calls local sessions.

For a single record, the Compliance API offers this endpoint:

```
GET /v1/compliance/apps/sessions/local/{local_session_id}
```

It retrieves one local session. The developer replaces `{local_session_id}` with the identifier of the session that the colleague clicked and sends a GET request. The path is the listing path, `/v1/compliance/apps/sessions/local`, with the identifier added at the end. The shorter path lists local sessions across the organizations the key may read, while the longer path returns just the one that the detail view needs.